A budget tracker with live formulas, a quarterly sales report written from CSV data, and a spreadsheet filled with the tables from a PDF can each start as one chat request to Claude. This prompt, for instance, yields an Excel file with formulas, formatting and even charts:

```
Create a monthly budget tracker with income, expense categories, and 
automatic calculations for savings.
```

Reports arrive as Word or PDF documents with charts and insights, and PDF extractions can include a summary chart. All three are typical uses of code execution and file creation in the Claude web, desktop and mobile apps.